**Q: Copying a starter template for a brand-new service, and it has `claude-fable-5-1` filled in. Keep it or change it?**

Change it. Claude Fable 5.1 is the previous version of Fable. It remains served, so the template's ID is valid, but new work should prefer Claude Fable 5.2, `claude-fable-5-2`.

Mythos follows the same rule. Claude Mythos 5.1 (`claude-mythos-5-1`) is also a previous version that is still served, and its preferred counterpart is Claude Mythos 5.2, `claude-mythos-5-2`, which only verified organizations can use.

| Previous, still served | Prefer for new work |
|---|---|
| `claude-fable-5-1` | `claude-fable-5-2` |
| `claude-mythos-5-1` | `claude-mythos-5-2` (verified organizations only) |

The 5.1 IDs are the right match when someone names "fable 5.1" or "mythos 5.1" specifically.